Some settings that affect a Claude Enterprise organization live outside Claude's admin settings, for instance in Claude Code managed settings or a device management tool. Because the security center, the page comparing settings with Anthropic's recommended configuration, has no way to read them, a person can confirm them through attestation instead. The controls for these settings say "Check manually."